**Q: What's `ant`? Saw it in a teammate's bash file next to some Claude calls.**

That is Anthropic's official command-line tool for the Claude API. It serves two uses: shell scripting, as in your teammate's file, and interactive work at a terminal. The `ant` CLI offers typed flags and response transforms, and its releases come from `github.com/anthropics/anthropic-cli`. Like the client SDKs, `ant` is a way of calling the Claude API yourself, so whoever uses it sends each request and handles each response. It is distinct from Claude Code, the agentic coding tool that provides its own agent loop, tool execution, and runtime.